**The last eval run on our cheaper Claude setup cleared every threshold we set. My manager asks whether we should squeeze out a bit more first. Should we?**

No. Ship it. An eval-driven cost-reduction search for a Claude-powered app ends with a joint confirm: a closing eval run that tests the chosen model, effort level and prompt together against their gates, meaning the pass criteria. When the joint confirm passes those gates, the configuration ships and the search is over. The prompt rounds, the effort cuts and the walk across model and effort pairings each have their own stopping rule, and the joint confirm's result decides the search overall. Had the run failed, the right move would have been an honest report of the best gated configuration, with no fresh search on the confirm data.